**One consent, then billing from the server**

Breweries send nightly batch logs to a reporting tool that summarizes them at 3 a.m. The developer wants each brewery to cover its own Claude costs, and worries that someone at the brewery would have to be awake to authorize every run.

Linked billing, a beta feature of the Claude API, asks for the customer's approval a single time. When the brewery approves the developer's OAuth app, a connection is created between the brewery's Claude organization and one of the developer's user profiles, which are records in the developer's organization that each stand for a customer. The nightly job then sends its requests as the developer's own operator service account and names the brewery's user profile, which directs the bill to that brewery. Endpoints, parameters and behavior can change during the beta.